**Who adds approved IP ranges to a Claude Enterprise account**

Restricting Claude to approved networks starts with a request to the organization's Anthropic Contact or to Anthropic's Support team. The Enterprise organization sends them every CIDR range (a block of IP addresses, such as `2001:db8::/32`) that it needs, taking care because a missing range could leave users locked out. They can then add those ranges to the account, which turns on IP allowlisting, a feature exclusive to Enterprise plans.